**My app needs to pass its own custom data to another participant in a Zoom Video SDK session on Linux, separate from chat. Is there a built-in way?**

The Command Channel is meant for that. The Zoom plugin's singleton-hierarchy guide in anthropics/knowledge-work-plugins describes it as custom command messaging between participants. Its interface is `IZoomVideoSDKCmdChannel`, and you get it from the SDK object with `getCmdChannel()`:

```cpp
IZoomVideoSDKCmdChannel* cmd = video_sdk_obj->getCmdChannel();

cmd->sendCommand(user, "custom-command-data");
```

`sendCommand()` takes the target user first and the command data second. On the receiving side, implement `onCommandReceived()` in the delegate, the object that holds your SDK event callbacks, and incoming commands arrive there.